**Pin the system prompt in cache and let the chat cache itself?**

*I'd like a fixed cache point on my Claude system prompt, without managing markers on the conversation. Can one request do both?*

Yes. Write `system` as an array of text blocks, give the block its own `cache_control` (an explicit breakpoint), and add a top-level `cache_control` for automatic caching:

```json
{
  "model": "claude-opus-5-6",
  "max_tokens": 1024,
  "cache_control": { "type": "ephemeral" },
  "system": [
    {
      "type": "text",
      "text": "You are a helpful assistant.",
      "cache_control": { "type": "ephemeral" }
    }
  ],
  "messages": [{ "role": "user", "content": "What are the key terms?" }]
}
```

The block-level marker caches the system prompt, and the automatic breakpoint follows the last cacheable block as messages accumulate. It occupies one of the 4 breakpoint slots. This pattern isn't available on Amazon Bedrock (`bedrock-runtime`), which rejects the top-level field.